# Timeline of one short clip under the QuickDesign skill

This sequence follows a hypothetical 22-word script through the rules that the QuickDesign skill (the quickdesign plugin in anthropics/claude-plugins-community) gives Claude for Seedance 2.0 video.

**First, the count.** Claude counts the words and takes `ceil(words / 2)` seconds, assuming about 2 words per second. Twenty-two words give 11 seconds, which is above the 4-second floor and within the 15-second ceiling, so no bump or split is needed.

**Next, the price.** The skill states that cost is linear, about 40 credits per second at 1080p R2V (reference-to-video), and describes its table as validated empirically. An 11s clip is listed at 440 credits. The neighboring entries are 320 for 8s, 480 for 12s, 520 for 13s, 560 for 14s and 600 for 15s, with 4-5s at 160-200.

**Then, the prompt.** The skill's template names the reference image as `@Image1`, describes the setting, quotes the speech, and closes with audio, text and format constraints:

```
@Image1 in the same setting. Standing at the kitchen counter.
The person says: "<full script verbatim>".
No music score. No subtitles or on-screen text.
Vertical 9:16 format.
```

All 22 words replace the placeholder in the second line.

**Before generation, the plan summary.** Claude is always to show the math: here 22 words, 11 seconds of speech, one segment, 11s at 440 credits. The summary exists so that the user can override the plan while no credit has been spent. A user who asked to pad this clip to 15s would move it to the 600-credit row.